When an agent generates an email, a developer may want an invalid address to throw an error, while a separate check on whether the user has previously written to that recipient results in a warning. Anthropic offers these two checks in "Building agents with the Claude Agent SDK" (September 29, 2025) to illustrate what it considers the best feedback an agent can get: explicit rules for the output, followed by an explanation of which ones failed and why. The approach is called defining rules.